**Models that allow larger skills in Claude Desktop on 3P**

"Models that allow larger skills" are the Claude models that Claude Desktop on third-party (3P) uses when skill scanning, its check for malicious content, has a larger skill to scan. The app prefers them in this order:

1. Claude Opus 5.6
2. Claude Opus 5.5
3. Claude Sonnet 5.6
4. Claude Sonnet 5.5

Before Claude Desktop 19.56994.0, the group has just two members, Claude Opus 5.5 and Claude Sonnet 5.5.